**Q: I run a service and want other developers to be able to use it through MCP. Which piece do I build?**

Build an MCP server. Within the Model Context Protocol (MCP), the server is the component you implement when the aim is to distribute a service to other developers. You typically won't need to write an MCP client for the same project, because real-world projects tend to implement only one side. The client is the right choice in the opposite situation, where an application needs to connect to third-party MCP servers that someone else has already built. Since you're the one offering the service, the server side is yours.